**Get Workspace: the field a key policy needs**

Get Workspace, an endpoint on Claude Platform, includes `compartment_id` in its response. That value is the workspace's compartment ID, the identifier entered in an AWS KMS key policy to let the workspace use an Anthropic customer-managed encryption key (CMEK). It is the same ID that the Claude Console shows on the Data retention page under **Encryption key**. In the policy, it goes into the `kms:EncryptionContext:anthropic:compartment_uuid` list.